**I've uploaded lots of files to my personal Claude account over the past year. I'm closing it with "Start fresh" now that I'm on a Team plan. Will the download have everything?**

It won't have the uploads. The "Download your data" copy that Claude offers after you choose "Start fresh" contains your chats, projects, and memory. The original files you uploaded aren't included. "Start fresh" closes your personal account without moving anything into your Team or Enterprise organization, and the account's data will be deleted per Anthropic's data retention practices. Because the closure can't be undone, make sure you have your own copies of any uploaded files you still need before you confirm and click "Delete account."